**I assumed running the Claude Code GitHub Action on a Claude subscription was an Enterprise-only thing. I'm on Pro. Am I out of luck?**

You can use it on Pro. The Claude Code GitHub Action accepts an OAuth token that authenticates with your Claude subscription, and that token is offered on five plans: Pro, Max, Ultra, Team, and Enterprise. To get one, run this command locally on your own machine:

```shell
claude setup-token
```

Store the resulting token in your repository as a secret named `CLAUDE_CODE_OAUTH_TOKEN`. The token is tied to the subscription of the person who ran `claude setup-token`, so avoid it for a secret that several repositories share.